Two requests land on a product manager's desk in the same week. The sales team wants a sidebar with account notes that shows inside Zoom during calls. The customer portal team wants Zoom's meeting interface to appear within the company's own product. She needs to tell engineering which toolkit each job takes.

A practical decision rule for this appears in the Zoom Apps SDK skill of the partner-built Zoom plugin, in Anthropic's knowledge-work-plugins GitHub repository:

- "I want a sidebar app inside Zoom" leads to the Zoom Apps SDK.
- "I want to embed Zoom meeting UI inside my product" leads to the Meeting SDK.

The sales sidebar therefore goes to the Zoom Apps SDK, which is for web apps running inside the Zoom client. The portal request goes to the Meeting SDK, where the company's website or desktop app hosts the meeting UI.